Before moving to Claude Fable 5.1, a hotel revenue-analysis copilot's team lists every code path that shortens a conversation and resends Claude's reasoning. They need to know which paths are at risk.

Claude Fable 5.1 has preserved thinking: it runs a prefix check that compares earlier thinking blocks with the conversation they came from. Thinking in these turns fails it:

- turns kept after a summary the app's own code wrote
- turns Claude produced while the app's code was summarizing in the background
- turns kept by pausing after compaction at a token threshold
- turns that come after a cut

For any of them, the team can remove the `thinking` and `redacted_thinking` blocks, or send `prefix_mismatch_behavior: "drop_block"` (beta header `thinking-binding-controls-2026-08-01`) on every request that includes those turns. Claude then reads them without that thinking, and output tokens can increase.